Two approvals stand between a restaurant menu-planning service and its goal of keeping its clients' retained Claude prompts and responses in its own Cloud Storage bucket. The buckets are active, and the developer can't tell whether to contact Google or Anthropic next.

The arrangement is Enterprise Frontier Safeguards (EFS), in beta (Preview on Google Cloud), on Claude Models on Google Cloud (Google managed). Enrollment goes to Anthropic first and to Google second, and it applies to the project that calls Claude.

1. In the Verification Portal, the developer opens **Enterprise Frontier Safeguards** under **Programs** and turns on the project under **Google Cloud projects**. If the project is missing from that list, the account team is the one to ask.
2. The developer then asks the Anthropic account team to have Google enroll the project in EFS.